**Q: My understanding is that Twinkle Hub's US data goes beyond Congress and also takes in SEC filings and Fed data. Have I got that right?**

Yes. Twinkle Hub, an open data service listed in the Claude marketplace, names seven kinds of United States data: the Federal Register, Congress, SEC filings, Federal Reserve data, Census data, federal spending and the US Code.

For Congress, the listing specifies bills, votes and members. SEC filings and Federal Reserve data are therefore both included, and they are queried through the same interface as the congressional records, the Federal Register and the US Code.